**Letting the whole design team use my prototype setup**

*I've tuned /design-handoff in Claude Cowork until it builds prototypes our way, and now I'm the bottleneck because everyone sends requests to me. Can the others use my version?*

Yes, share the customized skill with your teammates. Your version of /design-handoff, which started as the generic skill in the Design plugin for Claude Cowork, now carries your component map, your data fixtures and your wrapper page. Once it's shared, any designer on the team can go from spec to clickable build the same way. Concept testing then stops waiting on someone who knows how to wire frames by hand.